**One cache type, and it must still be stated**

Only one cache type exists for prompt caching in the Claude API, and it is named `ephemeral`. Having a single option doesn't make it optional: the request has to state it in a `type` field. On a text block holding a store's returns policy (the variable `POLICY`), the Python form looks like this:

```python
{
    "type": "text",
    "text": POLICY,
    "cache_control": {"type": "ephemeral"},
}
```

The key that holds this setting, and marks the block as the end of the cached text, is `cache_control`.